Two translators at a localization company have each asked for more room to spend on Claude. Their budget owner has decided to grant one ask and turn down the other, and wants yes and no buttons in the team's internal tool.

The Claude API's beta Spend Limits API handles both decisions on a spend limit increase request. Each is a `POST` to the request's own path, and only the last segment differs:

```
POST /v1/organizations/spend_limit_increase_requests/{spend_limit_increase_request_id}/approve
POST /v1/organizations/spend_limit_increase_requests/{spend_limit_increase_request_id}/deny
```

The path ending in `/approve` approves a pending spend limit increase request, and the path ending in `/deny` denies a pending one. Both operations are defined for requests that are pending. The tool's yes button sends the first call with the granted request's ID in place of `{spend_limit_increase_request_id}`, and the no button sends the second call with the other request's ID.